Some model gateways refuse streaming, and that refusal can break model calls after self-hosted Claude Managed Agents is upgraded from 0.16.0 or earlier. The case concerns gateways of the `anthropic-messages` type that carry your server's calls to the inference provider. To keep those calls working, switch streaming off for the gateway by giving `inference.gateway.streaming` the value `false`. Put the value in the new release's files while the old release is still running.